How does a poller finish instead of waiting for more work? For a self-hosted Claude Managed Agents worker started by a webhook, two behaviors are needed: polls that do not block, and an iteration that stops when the environment's queue has nothing left. In the Python SDK's `client.beta.environments.work.poller(...)`, non-blocking polls come from `block_ms=None` (a numeric `block_ms` ranges from 1 to 999), and stopping on an empty queue comes from `drain=True`. The standard example of this pattern also sets `reclaim_older_than_ms=2000` to re-claim items leased to a dead worker.